Ravi handles social media for a community sports club. The club's volunteer developer set up an agent in which Claude makes highlight videos and posts them, but some uploads fail at the last step because the file is too large or in the wrong format.

A check before the upload addresses this. The video creation agent's system prompt, where a developer gives Claude its instructions, can include this line:

```
Check file sizes and formats before attempting uploads.
```

Examining the file first is an environment inspection step: Claude observes the actual state of what it produced instead of acting blindly. The order matters, since the check comes before the upload attempt and so helps Claude catch the error early. The volunteer can pair it with a later check in which the agent confirms that posting to the social platform succeeded.